**Troubleshooting: no access to Enterprise Frontier Safeguards on Claude Platform on AWS**

These entries cover common obstacles to getting Enterprise Frontier Safeguards (EFS), a beta feature configured in the Claude Console.

**The Programs page has no Accept terms button.**
Normally you accept the terms from the **Enterprise Frontier Safeguards** card at platform.claude.com/settings/programs. When the button is missing, choose **Open Verification Portal** on that page and accept there, confirming the program requirements first if the portal asks. An organization whose Anthropic account team has already provided access doesn't need to accept through these screens at all.

**The portal card reads Apply.**
You need to submit an application. EFS is offered only to eligible organizations, and one that Anthropic hasn't approved must apply before it can proceed. Approval gives you EFS for internal use. Offering it to your customers needs Anthropic's approval of your company for that purpose.

**The portal card reads View.**
An application from your company exists. On its page, **Finish setup** leads to the terms. With no such button, the next step is to wait for the decision.

**The organization has HIPAA readiness on.**
EFS isn't available to it. A Business Associate Agreement with Anthropic is a different matter, and on Claude Platform on AWS it doesn't block EFS on its own.

**The organization is in another Anthropic access program.**
EFS can't be combined with certain programs, though the Cyber Verification Program is compatible. List your programs for your Anthropic account team or Anthropic support.

**Nothing above fits, or the portal won't open.**
Ask your Anthropic account team or contact support.